The founder of a hardware distribution business has ten minutes between meetings and no wish to type out a company history for a setup wizard. The `/regulatory-legal:cold-start-interview` skill of the Regulatory Counsel plugin, in Anthropic's claude-for-legal repository, does ask what her company does, and calls it "the single most important context." Its reason is that the playbooks of a SaaS vendor, a hardware distributor and a services firm are completely different. The answer also shows which regulators plausibly belong on the watchlist of agencies to monitor.

She has two short ways to answer. She can paste a link to the company website, its "about" page, its Wikipedia article or its latest 10-K, and Claude extracts what it needs. Or she can give one sentence on what the company sells, to whom, and how: direct sales, channel, marketplace or subscription.